**Q: Opus 5.5 tokens are double the price of Sonnet 5.5 tokens, so my coding agent's bill doubles if I switch. Right?**

Not necessarily. Every Claude Opus 5.5 token price, cache reads included, is indeed twice the Claude Sonnet 5.5 price. A more capable model can finish a task with less work, though, and that can offset much of the premium.

Anthropic measured this on its SWE-bench Pro subset, whose scores aren't comparable to the public leaderboard. Opus 5.5 at `low` effort solved 87.4% of tasks for $0.12 USD per solved task. Sonnet 5.5 at its default `high` effort solved 87.6% for $0.11 USD. The pass rates match inside run-to-run noise, and Opus 5.5 cost only about 7% more per solved task. Test that pairing on your own traffic.